# How to stage a Go agent's upgrade from Claude Opus 5 without breaking open sessions

This procedure suits a Go agent on the Messages API whose sessions stay open for days. It covers the thinking, tool, and history changes needed for `claude-opus-5-6`.

1. **Fix the request settings.** Claude Opus 5.6 does not let you disable thinking or force a tool call. Delete the `disabled` thinking type and use `auto` where you forced tool use. Code from Claude Opus 4.8, 4.7, 4.6, 4.5, 4.1, and Claude Sonnet 5 makes the same edits.
2. **Port computer use.** Those same models move to the computer use toolset and update the agent loop.
3. **Expect thinking blocks.** Handle them in every response and budget for their tokens, which count toward `MaxTokens`. If your interface shows thinking or the text between tool calls, request summaries with `Display` (`display` in the API, `display_` in Ruby). This step also covers Claude Sonnet 5.5.
4. **Freeze the history.** Leave earlier turns unchanged and return every thinking block. This rule additionally covers Claude Opus 5.5 and Claude Sonnet 5.5.
5. **Route by account.** If you use several accounts, send each conversation to its original account or a linked one. This applies from Claude Opus 5.5, 5, 4.8, 4.7, 4.6, 4.5, 4.1, and Claude Sonnet 5.
6. **Split new sessions from open ones.** Step 2 alters `Tools`, and prompt revisions alter `System`. Go and C# use those names for `tools` and `system`, and Ruby uses `system_`. Release such changes to new conversations. Applying them to a session in progress might require dropping the blocks that fail.
7. **Test first.** Run the agent in a development environment before you switch production traffic.